`CLAUDE_CODE_SYNC_PLUGIN_INSTALL` is an environment variable for Claude Code's non-interactive mode, the one started with the `-p` flag. Set to `1`, it makes Claude Code wait until plugin installation completes before the first query. Without the variable, plugins install in the background, and they may not be available on the first turn. Export it ahead of the `-p` run:

```bash
export CLAUDE_CODE_SYNC_PLUGIN_INSTALL=1
```